During code review, a teammate on a water-utility meter-dispute tool spots a problem. The upgrade to the `anthropic` Python SDK 1.x moved the reply schema to its new place, but the rewritten line dropped the effort setting that the call used to send.

Both settings live in one parameter. A raw `output_format` dict from 0.x becomes the `"format"` key of `output_config` in 1.x. Where the call already passes `output_config`, for example to set `effort`, the schema is merged into that existing dict and does not replace it.

```python
# 0.x
client.beta.messages.create(
    ...,
    output_config={"effort": effort},
    output_format={"type": "json_schema", "schema": dispute_schema},
)

# 1.x
client.beta.messages.create(
    ...,
    output_config={
        "effort": effort,
        "format": {"type": "json_schema", "schema": dispute_schema},
    },
)
```

`effort` and `dispute_schema` are the tool's own variables. This merge applies to dict values only; a class passed as `output_format` to `parse()`, `stream()` or `tool_runner()` is left alone.